Server-managed settings are where the entire OpenTelemetry export for Claude Code cloud sessions is configured when the collector requires a credential. The endpoint has to be set there along with the credential, because once a credential is set in those settings, Claude Code removes endpoint variables that were set outside managed settings. This route doesn't configure Claude Tag sessions.

```json
{
  "env": {
    "CLAUDE_CODE_ENABLE_TELEMETRY": "1",
    "OTEL_METRICS_EXPORTER": "otlp",
    "OTEL_EXPORTER_OTLP_ENDPOINT": "https://collector.example.com:443",
    "OTEL_EXPORTER_OTLP_HEADERS": "Authorization=Bearer your-token"
  }
}
```